An operations engineer at a furniture retailer wants one cleanup script that can remove a single call recording, or everything tied to an engagement, a queue or a person. She expects to need four different permissions in Zoom Contact Center and wants the list before she writes any code.

According to the granular OAuth scopes reference in the Zoom plugin for Claude (a partner-built plugin in Anthropic's knowledge-work-plugins repository), one scope, meaning one named permission for the app, covers all four delete endpoints:

```
contact_center:delete:recording:admin
```

It appears beside Delete a recording, Delete engagement recordings, Delete queue recordings and Delete a user's recordings. The reference gives no separate delete scope per queue, user or engagement, so her script's four delete calls share that single entry. Finding recordings is a different matter, since the list endpoints use read scopes on `list_recordings`.